A newly hired localization coordinator at a kitchen appliance maker wants to see which approved term lists and writing rules her company has, and which languages she can translate from and into. She would like to look these things up from chat.

The DeepL plugin for Claude includes three groups of tools that fit her questions. For glossaries, it has `list-glossaries`, `get-glossary-info`, and `get-glossary-dictionary-entries`. For style and instructions, it has `list-style-rules`, `get-style-rule`, and `get-custom-instruction`. For language lookup, it has `get-source-languages` and `get-target-languages`.

The first two groups relate to a claim in the plugin's marketplace listing, which says that an organization's glossaries, style rules, and custom instructions are applied automatically so that terminology and brand voice stay consistent in every language. The language tools relate to the 100+ languages that the DeepL plugin translates across.